Trust is the hardest part of building agents for sellers, according to one company, which says Claude helps it meet a high standard. The agentic tools it is building monitor inventory, labor and sales, and they return real next steps instead of only an answer, with sellers staying in control. The company is Square, whose statement Anthropic published in its article on building commerce agents with Claude.